**Q: I assume the email-writing skill in Crossbeam Skills is just for single cold emails. Does it do anything else?**

It does more than single cold emails. The `ecosystem-informed-outreach-writer` skill in the Crossbeam Skills plugin for Claude drafts outbound emails and also sequences of 1, 3 or 7 emails. Its Claude marketplace listing calls the drafts "rep-quality" and says they serve any sales, partnerships or GTM (go-to-market) motion. Cold outreach is one such motion. The others named include warm/intent, re-engagement, expansion, event follow-up, referral and partner-angle outreach.